`client.messages.create` and `response.content` are the two pieces behind a send-and-print exchange in the Claude API TypeScript SDK. The awaited call takes `model`, `max_tokens` and `messages`. The `content` property of its result is an array of blocks, and the printing loop logs `block.text` only for blocks whose `type` equals `"text"`. Here `client` is an `Anthropic` instance and the model is `claude-opus-5-6`.

```typescript
const response = await client.messages.create({
  model: "claude-opus-5-6",
  max_tokens: 16000,
  messages: [{ role: "user", content: "What is the capital of France?" }],
});

for (const block of response.content) {
  if (block.type === "text") {
    console.log(block.text);
  }
}
```